`commonroom_list_objects` is the Common Room MCP tool that the roi-attribution skill uses for the first move in saving attributed accounts as a segment. The attribution leaves a set of matched Account records, and the skill has Claude find the organizations in Common Room that correspond to them, looking them up by domain:

```
commonroom_list_objects (objectType Organization)
```

The organizations found are the ones later added to the segment. The skill is part of Common Room's partner-built plugin in Anthropic's knowledge-work-plugins repository.